**Q: I'm new to medical coding tools and a bit puzzled. I installed the Claude for Healthcare plugin expecting a built-in list of CPT codes for procedure-coding, and there isn't one. Why not?**

Licensing is the reason. CPT descriptors are AMA-licensed, so by default no CPT data ships with the procedure-coding skill or with its connector. Your installation isn't missing anything.

The skill can still work with CPT. It will use a `cpt_codes` connector, with the tools `cpt_search_codes` and `cpt_lookup_code`, if one is configured. Without that connector, its README says it proposes CPT codes from model knowledge and flags them as pending verification against your own licensed CPT source.